**Q: We've had Claude Approvals running in observe mode for a while. How do I know when it's time to make it real?**

Compare its output with your reviewers' decisions. Claude Approvals is a check on GitHub pull requests that reports who still has to approve, following the policy file at `.claude/approvals.yml`. In observe mode, the check's title starts with **(observe mode)** and shows what the policy would decide, while the check normally counts as passing. Enforce the policy once those titles match what your reviewers actually decide on the same pull requests.

Two things change when you enforce. The **Claude Approvals** check can block a merge, and Claude can approve pull requests where the policy allows it. Before you enforce either starter policy, the repository needs two people with write access.